**The token service went down: will Word users recover on their own?**

During an on-call shift, a site reliability engineer sees the internal service that hands out gateway tokens fail for a while. It is the bootstrap endpoint, from which the Claude Office add-ins (Excel, PowerPoint, Word, Outlook) receive their LLM gateway configuration. He wonders whether he must email everyone once it is back.

The add-ins retry by themselves. When the refresh call made ahead of the token's expiry fails, the add-in tries again after about a minute. It then keeps trying at growing intervals, up to 90 minutes apart, until a call succeeds.

Active users have a second route. During this period the add-in also calls the endpoint before each message that a user sends, no more than once every 30 seconds. A writer sending a message after the fix triggers a call without waiting out the long interval.